Greater access for an AI agent means a greater need for its company to control and check its actions, and agents gain both uses and access as models improve. Anthropic ties this to a change in practice: businesses that used AI for answering questions are now deploying agents that act for users, draw on proprietary data and take on complex work spanning business units. This was the reasoning Anthropic gave on September 28, 2026 for its agent-security collaboration with NVIDIA.